**Q: New to the single-agent-loop-kit. After the returns subagent gets folded in the support-desk example, what's left to do?**

Three more changes followed the returns fold (`v1`) in the support-desk example plan in Anthropic's single-agent-loop-kit repository. Folding means moving a subagent's work into the main agent, and each change is a numbered variant compared with the last variant that was kept.

- `v2` folds `orders` and `shipping` together in one change, since both are thin and read-only, with 3 tools in total.
- `v3` folds `account`.
- `v4` calls `diagnostics` as a tool with a structured result.

All three items were unticked in the plan from the 2026-10-08 audit, with their result fields empty.